**New to the Python SDK. My tunnel is active and I want a smoke test against an echo server with a hello tool. Which method should I call?**

Use `client.beta.messages.create()`, the beta Messages endpoint. MCP tunnels on Claude Platform are in research preview, and a tunneled Model Context Protocol server is reached through the MCP connector beta. This test uses `claude-opus-5-6`:

```python
client = anthropic.Anthropic()

response = client.beta.messages.create(
    model="claude-opus-5-6",
    max_tokens=1000,
    messages=[{"role": "user", "content": "Use the hello tool to greet tunnel."}],
    mcp_servers=[
        {
            "type": "url",
            "url": "https://echo.YOUR_TUNNEL_DOMAIN_HERE/mcp",
            "name": "echo",
        }
    ],
    tools=[{"type": "mcp_toolset", "mcp_server_name": "echo"}],
    betas=["mcp-client-2025-11-20"],
)

print(response)
```

Swap in your own tunnel domain, and confirm that `/mcp` is the path your server expects. The credential must work in the workspace where the tunnel was created.